Minutes after a launch message goes out, a staff engineer replies in the team channel: "Before I point this at our repo, where does the code actually go, and does it end up training a model?" The platform lead who owns the channel needs a short, accurate answer about Claude Code.

The launch announcement in the Claude Code communications kit supplies one. Claude Code runs on the user's machine and talks directly to Anthropic's API, with no third-party servers in the loop. It asks before editing files or running commands. Under the organization's Enterprise agreement, Anthropic does not use its code or prompts to train its models. That training statement is tied to the Enterprise agreement, so the lead should confirm it matches the company's plan before repeating it. She adds the Data Usage and Security links for anyone wanting details.